**Silence, failure, or success in the server log**

An empty result when you search a self-hosted Claude Managed Agents server's log for its storage test is a reason to read the logs and see whether the server started at all. A failure looks different: the log carries `the file store failed its check`, and the explanation sits in that same line's `error` field. Storage for the Files API (preview) is ready when the log instead reads `the file store works: the server wrote, read and deleted an object`.